**Q: I'm listening on the session's main stream during a workflow run. I see threads starting and finishing, but never what they say. Am I missing a setting?**

You aren't. That is how Claude Managed Agents (beta) splits the events of a workflow run's threads, the session threads in which the run's agents work. Four event types from each thread also arrive on the primary stream:

- `session.thread_created`
- `session.thread_status_running`
- `session.thread_status_idle`
- `session.thread_status_terminated`

Message events stay on the thread's own stream, so stream or read that thread to see its messages. For webhooks, the server sends a run thread's thread webhooks as it does for any child thread. The run's own `workflow_run.*` events don't trigger webhooks.